**Can anything be ruled out in a Claude cost-reduction search without running the eval at all?**

Often, yes. Before spending on eval runs, do paper arithmetic with the rate card, the list of token prices you have fixed as your pricing basis. That calculation can exclude whole configurations with zero eval runs.

Suppose the goal is a setup that is cheaper than your current one at equal or better quality. If the prices alone show that a candidate cannot come in under the incumbent's cost by your registered margin, measuring its quality tells you nothing you can act on, and it can be dropped. Use the same basis for the arithmetic as for the later measurements: the same price sheet, the same choice of cache-adjusted or flat, and promo or standard pricing.